**Trying a runner under your own login can erase your git settings**

Priya wants a quick test of a Claude Code self-hosted runner (public beta, Team and Enterprise plans) on her workstation, with Anthropic handling git so she needs no keys. Her plan is to launch it from her usual terminal.

That plan would cost her her git setup. With `--use-anthropic-git-proxy`, the flag for the Anthropic git proxy, the runner deletes and replaces the global git config of the user it runs as. This happens at startup and again before each session, and no backup is kept. Any login or credential helper stored there is lost. Settings written by the runner's `--configure-git` flag survive.

Priya should run the runner as a dedicated user or in a container, never as her own user.